# Worked example: a deep link in a container script

An engineer wants a script in a minimal Linux container to have Claude Code review open pull requests and save the result to a file. The first attempt uses a Claude Code deep link, a `claude-cli://` URL, opened from the shell:

```bash
xdg-open "claude-cli://open?repo=acme/payments&q=review%20open%20PRs"
```

**First run.** The shell says that `xdg-open` isn't found. That command ships in the `xdg-utils` package, and containers often omit it, as do minimal server images and WSL distributions. The engineer installs it with the distribution's package manager and tries again:

```bash
sudo apt install xdg-utils
```

**Second run.** The command now executes, yet no window appears. The container has no desktop environment, and on such a Linux system `xdg-open` may have nothing to dispatch the link to. Installing the package supplied the command but not a desktop.

**Rethinking the goal.** Even on a full desktop, the link would not do what the script needs. A deep link opens a new terminal window with the prompt in the input box, and the prompt stays unsent until a person presses Enter. The script wants output that it can store, with nobody at a keyboard.

**Resolution.** The engineer moves the job to the non-interactive mode of Claude Code, which runs Claude from a script and captures the output without opening a terminal. The `xdg-open` line moves to a shell alias on the engineer's Linux desktop, where a terminal window with a prompt to read and edit is the desired result.